**Q: How much of my output bill is thinking? I'm streaming and can't spot a breakdown in the early events.**

Look at `usage.output_tokens_details.thinking_tokens` in the Messages API response. This field, added May 27, 2026, tells you how many of the billed output tokens were extended thinking. It is a breakdown of the output tokens you were billed for, and you need no beta header to receive it.

The early events of a stream won't have it. When streaming, the breakdown shows up only on the final `message_delta` event, so your stream handler should read `thinking_tokens` from that last `message_delta`.